**`FIRST_REVIEW_SCHEMA`**

`FIRST_REVIEW_SCHEMA` defines the baseline reply in the Claude Cookbook scheduled repository reviewer (Python Claude Agent SDK). It requires a string `review_id`, a `verdict` of `ok` or `concerns`, and a `findings` array. Each finding requires `id`, `file` and `summary` strings, and those ids drive the continuity proof between runs.

```python
VERDICT_VALUES = ["ok", "concerns"]
FINDING_SCHEMA = {
    "type": "object",
    "properties": {
        "id": {"type": "string"},
        "file": {"type": "string"},
        "summary": {"type": "string"},
    },
    "required": ["id", "file", "summary"],
}
FIRST_REVIEW_SCHEMA = {
    "type": "object",
    "properties": {
        "review_id": {"type": "string"},
        "verdict": {"type": "string", "enum": VERDICT_VALUES},
        "findings": {"type": "array", "items": FINDING_SCHEMA},
    },
    "required": ["review_id", "verdict", "findings"],
}
```